**Q: Our Messages API call runs code execution and uses a document uploaded with the Files API. It's all one request, so EFS protects the lot, correct?**

Not all of it. In a workspace configured for Enterprise Frontier Safeguards (EFS, in beta), the Messages API request is covered whichever Claude model it targets. What EFS leaves out is data that a Claude Platform feature stores for its own use, and that exclusion holds even when the feature is used inside a Messages API request.

In your example, the code execution container and the Files API upload are both outside EFS. Batch API results and Claude Managed Agents sessions are further examples of excluded data. Check the data retention rules of each such feature separately.